The read tools of the bolna connector let Claude retrieve information from an account on Bolna, the voice AI platform for phone-calling agents. There are six read operations: list agents, get agent details, list call history, get call details and transcript, list call batches, and get account info and wallet balance. The connector groups these separately from its write tools, which create, update and delete agents.